**Q: If I switch Claude Code's `availableModelsMatch` to `"exact"`, I assume it's literal string matching, so dated model IDs and aliases like `"opus"` stop working. Correct?**

No, both keep working. With `"exact"`, a model ID entry in the `availableModels` allowlist permits only the version it names, but that includes the version's dated Anthropic model ID. An entry of `"claude-opus-4-5"` therefore also permits `claude-opus-4-5-20251101`.

A family alias such as `"opus"` still permits the whole family, unless another entry in the list names a model in that family. What `"exact"` removes is the extension to later versions: `"claude-opus-5"` no longer permits `claude-opus-5-5`. The setting works only in managed settings and requires Claude Code v2.1.283 or later.